**Q: I keep my team's designs on Miro boards and write code with Claude Code. Is there anything that connects the two?**

There is a Miro plugin, listed in the Claude plugin marketplace, that connects Claude Code directly to your Miro boards. Its listing describes this as secure access to Miro boards. The plugin works in both directions. Claude can read the context of a board that already exists, and it can also create new boards and generate diagrams, docs and tables. The listing also says that it can turn designs into code, so a design on a Miro board can be the starting point for an implementation done from Claude Code.